Luca is designing a detail screen for an internal admin portal. It should show everything about one rule that lets an outside identity into his company's Anthropic organization, and he needs real field names for the layout.

The data comes from the Claude API's beta Get Federation Rule endpoint, `GET /v1/organizations/federation_rules/{federation_rule_id}`, which returns the rule binding an external OIDC identity to Anthropic. Fields in the example response can be arranged in groups:

- Labels: `id`, `name` (for example `prod-deploy-pipeline`) and `description`.
- Issuer: `issuer_id` and `issuer_name`.
- Token: `oauth_scope` and `token_lifetime_seconds`.
- Workspaces: `applies_to_all_workspaces` (`true` in the example), `workspace_id` (the legacy binding) and `workspace_ids` (an array of strings).
- `attributes`, shown as `{"foo": "string"}`.

The portal's backend has to authenticate with an OAuth access token holding the `org:admin` scope. An Admin API key is not accepted by this endpoint.